**Auto-review is on, but my scheduled task in Claude Science never got reviewed. Bug?**

That's expected. Claude Science auto-review, which has Claude check its work after an analysis in which it ran code, doesn't run in scheduled tasks or in Cowork. It works on a computer, either at claude.ai or in the Claude desktop app, and some chats don't support it.

When a review doesn't start, you have two options: select **Review** in the chat's activity panel, or ask Claude to check its work.